A team whose model gateway can't be made to accept streamed calls needs its self-hosted Claude Managed Agents server to stop streaming. Preparation comes first. The gateway and its proxies get read timeouts equal to `limits.model_call_timeout` (20 minutes unless changed). A server on a different provider moves to the `gateway` provider, but only after dropping settings that provider rejects, `inference.model_fallback` among them, because leftovers keep the server from starting. With that done, the team gives `inference.gateway.streaming` the value `false` and applies the change.